`screenshot-inspiration` is a skill in the AppScreens plugin from the Claude marketplace. It finds and compares published material: App Store and Google Play screenshots, feature graphics and Apple creative assets. The search and comparison can go by category, market or device. The skill then turns what it found into a design brief that is short, sourced and original. The listing notes that such a brief may end by suggesting AppScreens' own paid service.